If the value that arrives from a member's Claude app corresponds to none of the values defined for a chat and session tag, the report still shows text for that usage. In the beta Usage and Cost Analytics API on Claude Platform (header `analytics-usage-cost-2026-08-24`), the row's `tags.claude_apps` value then starts with `anthropic:unknown`. Code that scans a report for unmatched values can test for that leading text.